**Working Memory and the context window**

Claude Academy's AI Capabilities and Limitations course uses the name Working Memory for one property of AI models: everything a model pays attention to lives inside a fixed-size workspace called the context window. The model can attend to whatever is in that window, and it cannot attend to anything outside it.

The course describes the property in terms of two zones. A model's working memory is in its *capability zone* when three conditions hold: the material fits comfortably in the window, the session is current, and the user is supplying relevant context. It enters the *limitation zone* when documents or conversations become very long, when the user expects continuity from one session to the next, or when critical information is buried in the middle of long input.

Working Memory differs from the other properties of AI models in how it fails. The others degrade gradually, while the context window limit is hard-edged, a cliff rather than a gradient. Things work until they don't. The failure mode is silent truncation, in which material is cut off, and the user won't always be warned that this has happened.

Consider someone who pastes in a short memo, explains the audience and asks for edits in the same conversation. That request sits in the capability zone. A person who has kept one conversation going through a very long series of documents is in the limitation zone. Because the limit is a cliff, good answers earlier in that conversation are no guarantee about the next one, and the absence of a warning does not show that everything still fits.